Team size, timeline and the existing tech stack count as constraints on a design, while scale, latency, availability and cost count as non-functional requirements. A third category, functional requirements, captures what the system does. Collecting all three is the job of Requirements Gathering, step 1 in the framework of the `system-design` skill, which ships in the Engineering plugin in Anthropic's GitHub repository anthropics/knowledge-work-plugins.